A consultancy deploys the same contract-summarizing agent on Kubernetes for three customers, each on a different cloud. The buckets exist, and the engineer must now decide what each server may do with its bucket.

In self-hosted Claude Managed Agents, the bucket is the file store behind the Files API (in preview), and the access goes to the server's workload identity, the identity that the server runs as. The grant differs by provider:

| Storage | Access to the bucket |
|---|---|
| Amazon S3 | Permission to get, put, delete, and list objects, and to abort multipart uploads |
| Google Cloud Storage | The Storage Object User role |
| Azure Blob Storage | The Storage Blob Data Contributor role |

The Google and Azure customers each need one named role. For the AWS customer, the engineer grants the four object permissions and also the permission to abort multipart uploads.